Marisol runs a small landscaping crew and knows enough Go to automate chores. She has the latitude and longitude of a job site and wants Claude for Desktop to tell her what the weather will do there, but she can't see how coordinates become a forecast.

The `get_forecast` tool in the Model Context Protocol (MCP) weather server tutorial for the Go SDK does it with two requests to the National Weather Service API. First it calls `https://api.weather.gov/points/{latitude},{longitude}`. That response contains another address in `properties.forecast`, which the tool then fetches to get the forecast periods. It formats at most the next 5 periods and joins them with `\n---\n`:

```go
var forecasts []string
for i := range min(5, len(periods)) {
	forecasts = append(forecasts, formatPeriod(periods[i]))
}
result := strings.Join(forecasts, "\n---\n")
```

In this code, `formatPeriod` is the tutorial's helper that prints a period's name, temperature, wind and detailed forecast.